# Troubleshooting: `Shift+Up` does not change the effort level in Claude Code

**Symptom.** In the Claude Code prompt input, you press `Shift+Up` to raise the effort level by one step, or `Shift+Down` to lower it by one, and either nothing happens or the window scrolls.

**Check the terminal first.** Apple Terminal, Git Bash and Konsole are among the terminals that don't always hand these key combinations to Claude Code. Use the alternates: `Ctrl+X =` raises the level and `Ctrl+X -` lowers it. Release Ctrl after `Ctrl+X` and only then press the second key, since terminals such as Apple Terminal don't send `Ctrl+=`. Either pair changes the level for the current session only.

**Then check how you connect to Claude.** The requirements depend on the connection:

| Connection | What the effort shortcuts need |
| :- | :- |
| Claude subscription or Anthropic API key | Claude Code v2.1.311 or later, in a session that fetches feature flags. `Ctrl+X =` and `Ctrl+X -` need v2.1.323 or later. |
| Cloud providers | v2.1.354 or later, running Fable 5.1 or later, or version 5.5 or later of Opus, Sonnet or Haiku. Unavailable when `CLAUDE_CODE_DISABLE_EXPERIMENTAL_BETAS` is set. |
| Claude apps gateway | Not available. |

One combination is easy to miss. A subscriber on v2.1.315 in Git Bash meets the version requirement for `Shift+Up`, but the terminal may not pass the key along, and the `Ctrl+X` fallback isn't there until v2.1.323.

**If the level still doesn't move.** Pick a level with the `/effort` command. With no arguments it opens an interactive slider, and followed by a level name, as in `/effort high`, it sets that level directly.